A recipe app's developer inherits a support router with a buffer, a loop and a "finished yet?" flag, all there to stitch fragments of Claude's answer together before a label is looked up. No person ever watches that text appear.

Streaming, which delivers a response in pieces, has no job here. Anthropic's Python ticket classification example parses Claude's whole response at once, so it doesn't stream. Its deployment version says so explicitly when calling Claude Haiku 5.5:

```python
message = client.messages.create(
    model="claude-haiku-5-5",
    max_tokens=2048,
    output_config={"effort": "low"},
    messages=[{"role": "user", "content": classification_prompt}],
    stream=False,
)
```

The evaluation version of the example makes the same request and omits the `stream` argument. In both, the code receives a complete `message`, checks whether Claude declined, and then runs its regular expressions over the full text to extract the summary and the category label.